Five choices are offered to a user describing where they practice during setup of Anthropic's Corporate Counsel Plugin. Four are categories: a solo or small firm with no hierarchy, a midsize or large firm, in-house, and government, legal aid or clinic. The fifth is an opt-out, worded "My practice doesn't fit any of these." This list is the practice-setting question in the `/cold-start-interview` skill of corporate-legal, found in the anthropics/claude-for-legal repository.